**Glossary for async tools on the Claude Messages API**

**Async tools.** A Messages API feature in which the application answers a slow tool call immediately and supplies the outcome afterward, so that Claude keeps working.

**Async functions.** A different subject despite the similar name. Python's `AsyncAnthropic` and `@beta_async_tool` deal with async functions in application code and are unrelated to the async tools feature.

**Running result.** A `tool_result` block with `status: "running"`. It leaves the call open. Claude reacts to one in any of three ways: by calling `wait`, by calling other tools because work remains, or by telling the user something and ending its turn without a tool call.

**Final result.** Any `tool_result` block that isn't a running result. It ends the call.

**Wait tool.** The tool named `wait`, which Claude calls when it has nothing else to do or say until a result arrives. The application leaves the call unanswered for as long as the slow tool runs. During that stretch there is no open request and no connection kept by the API.

**The terms in sequence.** Take a coding agent whose `run_tests` tool needs 4 minutes. Its conversation uses three requests:

1. The application sends the user's task, and Claude calls `run_tests`.
2. The application adds a running result right away. Claude says that the tests are running and calls the wait tool.
3. Four minutes later, the application adds the `wait` result and the final result of `run_tests`. Claude reports which test failed.